**How to do a quick setup of Anthropic's corporate-legal plugin**

The corporate-legal plugin, published in the GitHub repository anthropics/claude-for-legal, is configured by its cold-start-interview skill. The skill gives Claude instructions for interviewing the user and writing a practice profile, the plain-text config file that the plugin's other skills read. The quick start path is the shorter of its two routes.

1. Start the interview:

```
/corporate-legal:cold-start-interview
```

2. Pick the quick option when asked. The interview's opening line explains that it wants to understand which areas of corporate work are actually live for you, so that it sets up only what you need and skips the rest.

3. Answer Part 0, which covers your role, your practice setting and your integrations. Then say which modules are active among M&A, Board & Secretary, Public Company and Entity Management. The skill tells Claude to ask nothing beyond these on the quick path.

4. Let Claude write the config. Every field that was not asked about carries a `[DEFAULT]` marker.

5. Read the closing message. It says you can start using the commands now, and it names the three areas filled with defaults: materiality thresholds, disclosure schedule format and board-minutes format. It also says that when a skill's output feels off, the cause is usually a default you should tune, and that the skill will tell you which one.

6. Deepen the setup whenever you like. The first command below runs the whole interview at any time, and the second redoes a single part:

```
/corporate-legal:cold-start-interview --full
/corporate-legal:cold-start-interview --redo <section>
```